Fast pull request CI for a Claude plugin marketplace comes from limiting the per-plugin checks to what the diff changed, while the invariant check and the schema check still cover the entire marketplace file every time. In `validate-plugins`, the composite action in anthropics/claude-plugins-community, the diff-gated checks are steps 30, 40 and 41, and the full-file ones are steps 11 and 20. To turn off step 30, set `skip-external`; to turn off steps 40 and 41, set `skip-local-folders`. Each is `false` unless changed.